**Cleanup task: this Python check finds zero targets for a Claude Tag Bundle. So it's unattached?**

```python
import anthropic

client = anthropic.Anthropic()

targets = client.beta.organization.claude_tag.bundles.targets.list(
    "capp_011CZkZjLP1cWxj5EtMmdgbq"
)

count = sum(1 for target in targets)
print(count)
```

A zero here means only that the Bundle, a named set of access such as connectors and repositories, has no channel or workspace targets. The Claude Tag API (beta, Claude Enterprise organizations only) doesn't show attachments to anything else. The Bundle could be attached to your Slack defaults, the organization-wide values set in claude.ai, or through a rule that attaches it to channels by name. A count of one or two is just as inconclusive, because a rule can cover many channels without showing up. Check the Bundle in claude.ai before you mark it unused.